**Q: We're on GitLab. Last time I tried having Claude Code post review comments on a merge request, it said the target was unsupported. Still a dead end?**

No. Claude Code 2.1.257 (September 1, 2026) improved the command that posts review findings as comments:

```
/code-review --comment
```

Before that version, a GitLab merge request was reported as an unsupported target, which matches what you ran into. The release made the command post its findings on GitLab merge requests, and it does so through `glab mr note`. If the unsupported message still appears, run `claude --version` and check whether your installation is older than 2.1.257.